An unusual filing or non-standard deadline may have no typical date range to be compared against. Such a deadline is still recorded for the clinic: the rough check on its due date is skipped, and the entry's `warnings:` field carries a note that no plausibility band applies. That is how Anthropic's legal-clinic plugin (claude-for-legal repository) handles a deadline type with no known band in its `deadlines` skill.